Partway through a price comparison for a restaurant's supply orders, Lucía's automated browser session has opened several supplier sites. She wants a way to see what is open and to tell the pages apart before anything is clicked or closed.

The browser toolset of the Claude beta Messages API includes `list_tabs` for this. The action, whose input type is `BetaBrowserListTabsInput`, lists all open tabs and gives three things for each: its tab_id, its title and its URL. The title and URL show which supplier page a tab holds. The tab_id is the identifier that other browser actions take: `close_tab` closes the tab with a given `tab_id`, and `left_click_drag` and `left_mouse_down` accept an optional `tab_id` that otherwise defaults to the active tab.